Imagine a reporting tool that must serve Claude Enterprise (claude.ai) organizations as well as Claude Console organizations. The two legacy options each cover only one of the products. One API covers both, accepting an Analytics API key from Claude Enterprise and an Admin API credential, such as an `sk-ant-admin01-...` key, from Claude Console. It is the Usage and Cost Analytics API, and it is in beta.